Reviewing a junior colleague's pull request, Lars sees that the script for their Claude Code plugin opens and scans the same config file again for every option it reads. He wants a leaner pattern to suggest.

Under performance optimization, the plugin-settings parsing guide in the plugin-dev toolkit (anthropics/claude-plugins-official) recommends caching. The script parses the frontmatter, the YAML between the `---` lines of `.claude/plugin-name.local.md`, a single time into a variable. Each field then comes from that cached variable. The guide states the thing to avoid directly: "**Don't:** Re-parse file for each field."

```bash
# Parse once
FRONTMATTER=$(sed -n '/^---$/,/^---$/{ /^---$/d; p; }' "$FILE")

# Extract multiple fields from cached frontmatter
FIELD1=$(echo "$FRONTMATTER" | grep '^field1:' | sed 's/field1: *//')
FIELD2=$(echo "$FRONTMATTER" | grep '^field2:' | sed 's/field2: *//')
FIELD3=$(echo "$FRONTMATTER" | grep '^field3:' | sed 's/field3: *//')
```